**Closing a leaked stream can cost a server its data**

Suppose a worker token leaked on a self-hosted Claude Managed Agents deployment and you've already revoked and replaced credentials. An event stream opened with that token, or with a leaked key, may still be connected, and it can stay so until a server restart. Check for a database before you restart, since a restart wipes any server that lacks one. Streams opened with single sign-on tokens need no such step: each one closes a minute past its token's expiry.